Calling Model Context Protocol (MCP) tools autonomously, without first listing them, is possible for one kind of Claude Code plugin component. Commands pre-allow tools through an `allowed-tools` list, but the plugin-dev mcp-integration tool-usage reference says this other component needs no such list and can use whichever tool Claude determines is necessary, though it should still document the tools it typically relies on. That component is the agent, and the reference describes its tool access as broader than a command's.